**What happens when a Claude Code hook prints several JSON lines?**

*My hook's logger writes one JSON record per line to stdout. That was fine until I added a line with my hook decision, and now I get a parse error. Why only now?*

Claude Code has a specific rule for non-async hooks whose stdout has two or more lines that each parse as JSON separately, with the first line starting with `{` and the last ending with `}`. As long as no line is a JSON output object that sets a field, the whole output is plain text, which is why your log records alone caused no trouble. Once one line is such an object, the output becomes a parse failure. Print the decision object with nothing else on stdout.